**Q: How does the Common Room watchlist skill learn what my company sells, and does it look that up for every request?**

The skill calls this information "company context": what the user's company sells and who it sells to, its ICP (ideal customer profile). It tells Claude to load that context only when a step deals with fit, ICP or positioning, and to skip it for plain lookups.

The first place to look is `Me.company`, which gives the company's name, domains and a summary. If `Me.company` is empty, Claude is to look the company up as an Organization in Common Room, then search the web. When neither of those helps, Claude asks the user, and does so only once per session.